For an A/B test, a bike-repair advice service picks a random reasoning configuration on every Claude API request. No errors are logged, yet some replies that follow a parts lookup show no reasoning at all, and cached messages keep missing.

The randomizer is firing in the middle of a turn. An assistant turn, which includes an entire tool loop, runs with one `thinking` setting on models such as Claude Sonnet 5. When the setting differs between a tool call and its result, the API accepts the request silently and serves it with thinking off. It can also strip thinking blocks that would leave the turn invalid, and the change makes cached messages miss.

The service should choose the `thinking` value once, hold it until Claude gives its full response, and switch only for the next turn. To verify whether Claude thought on a given request, check the response for `thinking` blocks.